**Changing and testing a Claude Tag channel's rules**

After someone rewrites the standing rules for a Claude Tag channel, the result should be tried in a brand-new thread, because instruction edits take effect for new threads. Those rules, called channel instructions, live on the channel's settings page. To reach that page, find any reply Claude has posted in the channel and select the link beneath it labeled Configure.